**Q: If I create a Console Admin API key for our nightly job, is it tied to me personally? And is a key even the right choice?**

The key isn't yours. A Console Admin API key is a stored secret, and its owner is the Claude Console organization, not the person who created it. Whether it's the right choice depends on your job's environment. A key suits two situations: an automated job that has no identity provider, and a tool that accepts only a key as its credential. If your nightly job matches either one, go with the key. If the job's platform does have an identity provider, the other Console credential, a short-lived token with the `org:admin` scope, is the one that fits.